**Using the same model ID for both roles**

*For a quick smoke test I copy the request's model into the advisor tool. It failed with `claude-haiku-4-5`. Is self-pairing forbidden?*

Only for that model. In the Claude API advisor tool (beta), `claude-haiku-4-5` can be the executor (the request's `model`), but it is not a valid advisor (the tool's `model`) for any executor, itself included. The invalid pair returns `400 invalid_request_error`.

Every other supported executor accepts its own ID as the advisor, though a `claude-opus-5-6` advisor also needs the organization to meet its data retention requirement. For the Haiku 4.5 test, name another model, such as:

```json
{
  "type": "advisor_20260301",
  "name": "advisor",
  "model": "claude-sonnet-4-6"
}
```